A podcast editing service routes different jobs to different Claude models, and some jobs run as agents. The developer wants producers to add instructions in the middle of any job and needs to know which models accept them.

The feature is mid-conversation system messages. On the Claude API and on Claude Models on Google Cloud (Anthropic managed), both the Messages API and Managed Agents support it for the same models:

- Claude Fable 5.2, Claude Fable 5.1 and Claude Fable 5
- Claude Mythos 5.2, Claude Mythos 5.1 and Claude Mythos 5
- Claude Opus 5.6, Claude Opus 5.5, Claude Opus 5 and Claude Opus 4.8
- Claude Sonnet 5.6 and Claude Sonnet 5.5
- Claude Haiku 5.5

For Messages API jobs, the service appends a `role: "system"` message to `messages`. For Managed Agents jobs, it sends a `system.message` event.